A reviewer reads a pull request for a Windows meeting client in which one function makes the group rooms, places people in them and opens them, all on consecutive lines. She suspects something is missing between the first step and the rest.

The breakout room workflow in the partner-built Zoom plugin for Claude, which targets the Zoom Windows Meeting SDK, keeps those steps apart. After calling `IBOCreator::CreateBO`, the code waits for the `onCreateBOResponse` callback:

```cpp
creator->CreateBO(L"Team Alpha");
creator->CreateBO(L"Team Beta");

// Step 3: Wait for onCreateBOResponse callback...
```

The handler `OnCreatorRoleReceived` ends at that wait. Assigning users and starting the rooms come only afterwards, in a separate handler named `OnRoomsCreated`. To match the example, the pull request would end its creation function after the `CreateBO` calls and move the assignment and start calls into a function that runs once `onCreateBOResponse` has arrived.